**Why a second issuer gives no fallback in Claude**

Listing several issuer URLs for a remote MCP server does not give Claude alternatives to try. During OAuth discovery Claude takes the first issuer in the list, and it never moves on to the entries that follow. Order therefore decides which authorization server handles sign-in, and the developer's primary issuer has to come first. The list is the `authorization_servers` field of the protected resource metadata, the document through which Claude locates a connector's authorization server.